Per-share value for a drug pipeline shifts with the discount rate, probability weights and dilution assumptions an analyst chooses, so those inputs need to be adjustable. In a worked biotech due-diligence example, Claude delivered two tools for this. One was an interactive scenario dashboard with scenario toggles and controls for probability of success, peak sales, discount rate and timeline delay. The other was an .xlsx spreadsheet model in which editing an assumption updates pipeline net present value (NPV) and dilution scenarios. Results reflect the inputs and may not match actual outcomes.